Reading through the request options, the developer of a 3D-print farm manager hunts for the setting that makes Claude stop a slicing script after a minute, and for another that blocks risky commands. She assumes both are handled on Anthropic's side.

With the Claude API's bash tool, both are her code's job. It is a client tool, declared as `{"type": "bash_20250124", "name": "bash"}`, and Claude's part is to determine which command to run and return it in a `tool_use` block. Her application owns the other three pieces:

- **The shell process:** one long-lived bash process that runs every command.
- **The timeout:** when a command hangs, kill the shell and everything it started, then restart the session.
- **The safety checks:** an allowlist as a tripwire, with a container or virtual machine as the real control.

The application then returns the output to Claude in a `tool_result` block.